**Q: I tried coding agents early on and they were only good for little jobs lasting a few minutes. That's still about the ceiling, right?**

No, that describes the first stage only. Trend 3 of Anthropic's 2026 Agentic Coding Trends Report, "Long-running agents build complete systems," agrees that early agents handled one-shot tasks taking a few minutes at most, such as fixing a bug, writing a function or generating a test. By late 2025, however, the report says AI agents were producing full feature sets over the course of several hours. Its prediction for 2026 goes further: agents will be able to work for days at a time, building entire applications and systems with minimal human intervention, focused on strategic oversight at key decision points.